For one afternoon, a heating-repair dispatch company tried a new configuration option, `skills.store`, on each of its three agent servers together, then took it out again. A week later the team wants to return to 0.18.0 and assumes the experiment left no trace.

The assumption is wrong for self-hosted Claude Managed Agents. Once all servers have had the `skills.store` setting at the same time, releases 0.18.0 and earlier refuse the database, and removing the setting later doesn't change that.

A refusal rules out redeploying the old release, the rollback method that keeps every record. The team's remaining route is to restore its database backup and accept the loss of everything written since that backup started. An agent starting a dynamic workflow run, even a failed one, causes the same refusal.